Two steps of an 8D report, D6 and D8, come back blank when Anthropic's Claude for Manufacturing plugin drafts one. The reason is that they depend on events that must really have taken place. The other six steps of the eight-step report, D1, D2, D3, D4, D5 and D7, are drafted. A user who says "the customer wants a corrective action report" reaches the skill that works this way, `root-cause-capa`.